**Questions and answers: Shopify's Sidekick and the new merchant**

*What is Sidekick?*
It is Shopify's AI-enabled commerce assistant, powered by Anthropic's Claude on Google Cloud. The answers here draw on Anthropic's customer case study on Shopify.

*What does it do for someone opening a first store?*
Sidekick guides new merchants from store setup through SEO optimization to their first sale. It also turns natural language into complex analytics queries in ShopifyQL, Shopify's query language, combining multiple data sources.

*Why does Shopify stress small shops?*
Andrew McNamara, Shopify's Vice-President & Head of Machine Learning, described Sidekick as "a co-founder" that merchants can lean on. He saw particular value for small shops just getting into commerce, which typically have only one employee. Merchants his team had talked to, he reported, said that Sidekick "feels like a lifeline for small businesses."

*What results were reported?*
The case study said that new entrepreneurs could achieve their first sales in days rather than weeks. It also said that complex data analysis, which once required technical training, now happened through natural conversation.

*How does Shopify regard an outage?*
McNamara called resiliency and uptime critical, and he measured the cost against the same milestone that Sidekick helps merchants reach: "If we're delaying a merchant's first sale because Sidekick isn't there for them, we take that very seriously."